Up to a day can pass between attaching your own encryption key to a Claude Console workspace and the key taking effect, if that workspace already serves traffic. A team setting up a new workspace should therefore attach first and send requests afterward. The key in question is the customer-managed key (CMEK), held in AWS KMS, Google Cloud KMS or Azure Key Vault.